**We added a cap that cuts off runaway tasks in our Claude API agent. The wait we track barely moved. Did the change fail?**

You're applying the wrong test. A measured latency search marks most changes "kept" when they shorten the wait on the chosen metric, but a change that acts as a limit is judged on a different job. Look at three things on your eval:

- whether quality held,
- how many tasks the limit ended,
- what the new worst case is.

If the limit did its job on those terms, it's kept, even without a shorter wait on the chosen metric. Record the status with a one-line reason, and note whether the limit costs quality or money, since a kept change that does is a trade.